**Following up on Claude invitations**

One week into a Claude rollout on a Team or Enterprise plan, an admin has two questions to settle: which invitations haven't been accepted, and which staff members have begun using Claude. Invitations still marked pending should be sent again, which happens under Organization settings > Members. To see who has actually started, the admin goes to the user menu and opens Analytics.